The `commands/` directory in Tribe AI's Brand Voice plugin for Claude Cowork holds three files. Each file defines one slash command, an explicit entry point that a user types to trigger a skill workflow. The command takes the file's name after the `/brand-voice:` prefix:

```
├── commands/
│   ├── discover-brand.md          # /brand-voice:discover-brand
│   ├── enforce-voice.md           # /brand-voice:enforce-voice
│   └── generate-guidelines.md     # /brand-voice:generate-guidelines
```